**Why a shell command can still reach a blocked service**

A hook or shell command launched by Claude Code may go on connecting to Slack even though an administrator blocked the Slack connector. This happens because programs started on a developer's computer retain that developer's access to files and services. In a HIPAA-ready Claude Enterprise organization, a connector block only removes the connector from Claude, and having WebFetch off likewise leaves those local programs unrestricted. Limits on what runs and which hosts shell commands reach come from managed settings.